**The strict report template in full**

The strict version of the template pattern fixes the output structure of an Agent Skill on Claude Platform. It suits strict requirements such as API responses or data formats, and its lead-in leaves Claude no latitude:

````markdown
## Report structure

ALWAYS use this exact template structure:

```markdown
# [Analysis Title]

## Executive summary
[One-paragraph overview of key findings]

## Key findings
- Finding 1 with supporting data
- Finding 2 with supporting data
- Finding 3 with supporting data

## Recommendations
1. Specific actionable recommendation
2. Specific actionable recommendation
```
````